**An interrupted session with no pause event**

After interrupting a Claude Managed Agents (beta) session, you might see no sign on the event stream that a workflow run (one execution of an agent-written workflow) has paused, so the absence of an event doesn't prove the run is still working. A pause caused by the session's budget is different, because it is reported. Even then the report states the pause without naming its cause. That report is the `workflow_run.status_idle` event.